A scaffolding-rental firm already has a wildcard certificate for its website, and the developer connecting the yard-stock MCP (Model Context Protocol) server to Claude hopes to drop it in and supply nothing else.

MCP tunnels on Claude Platform, in research preview with access on request, ask for two runtime credentials:

- A **tunnel token**, which authenticates the outbound connection made by cloudflared, the tunnel connector.
- A **server certificate**, which the proxy (Anthropic's routing component) presents during inner TLS, the handshake between Anthropic's back end and the proxy.

That certificate must be signed by a CA registered on the tunnel, so the website certificate does not qualify merely by being valid elsewhere. Both credentials are needed in either provisioning mode. With programmatic access, the setup component fetches the token, generates the CA and certificate, and registers the CA. In the manual flow, the developer does those steps.